**Decision guide: matching a task to a Claude marketplace plugin**

Claude's marketplace lists 2453 plugins on its Plugins page (claude.com/marketplace/plugins), which presents them as a way of bringing the tools that a person already uses into every conversation with Claude. The cases below start from a task and point to the listing that describes it.

**If the task is a client meeting.** One plugin is described as helping to "Prep for client meetings, handle follow-up, and pull briefs together from the tools you already use." It fits work before a meeting, work after it, and the assembly of briefs. Its wording repeats the page's own theme of tools already in use.

**If the task is finding what is in an Informatica catalog.** The marketplace has a plugin whose description is governed catalog discovery for Informatica Intelligent Data Management Cloud. It is the listing to look at for someone who works with that Informatica product.

**If the task is adding CKEditor 5 to a codebase.** A separate plugin installs, configures and integrates CKEditor 5. Two questions do not narrow the choice here. Whether the team uses free or premium CKEditor 5, the listing covers it, and the stated scope is any JavaScript project.

Two of these three listings are defined by a product, namely Informatica Intelligent Data Management Cloud and CKEditor 5. The client meeting plugin is defined by a kind of work, and its description refers only to the user's existing tools.